Revenue controls and procurement controls are the two areas tested in a sample SOX (Sarbanes-Oxley) workflow for the fourth quarter of 2024. Workpapers for revenue control testing are generated with `/sox-testing revenue-recognition 2024-Q4`, and procurement controls are tested with `/sox-testing procure-to-pay 2024-Q4`. A third step belongs to the user, who looks over the sample selections and records the test results. Anthropic includes this three-step example in the README for its Finance & Accounting plugin.